**Quick reference, please: what authorizes usage and cost analytics calls on Console, Claude Enterprise and AWS?**

Each platform uses a different credential for the beta Usage and Cost Analytics endpoints, `/v1/organizations/analytics/usage` and `/v1/organizations/analytics/cost`:

| Platform | Credential |
| --- | --- |
| Claude Console organization | Admin API key or `org:admin` OAuth token |
| Claude Enterprise organization | a `read:analytics` key |
| Claude Platform on AWS | IAM actions `ListAccountUsage` and `ListAccountCost` |

On Claude Platform on AWS, requests are signed with AWS credentials, and Admin API keys and OAuth tokens don't work. Each request there covers only the workspaces in its endpoint's region, so an account with workspaces in several regions needs a request per region to see all of them.